**Why each turn of an agent costs more input than the last**

An input of 1,537 tokens on the first turn became 9,475 tokens on the 37th in a run where `claude-sonnet-4-6` handled 5 support tickets. The cause is accumulation: the entire history, including earlier tool results, goes to Claude with each tool use, so each turn enlarges the next input. Token consumption runs high, and a long task may hit its context limit early. This linear token growth is what the Claude Cookbook's November 24, 2025 baseline recorded for the Anthropic Python SDK's beta tool runner without compaction, the feature that replaces history with a summary.